**Hook blocks edits on my Mac but does nothing on Windows**

*Same Claude Code PreToolUse script, checks for `/src/` in the path. My teammate runs it under Git Bash, where `$PWD` shows `/c/project`, so slashes should be fine, right?*

They aren't. On Windows, Claude Code passes `tool_input.file_path` for `Write`, `Edit`, and `Read` with backslash separators, even when the hook itself runs under Git Bash. Your script sees input like this:

```json
"tool_input": {
  "file_path": "C:\\project\\src\\index.ts",
  "content": "..."
}
```

A test for `/src/` can never match that string. The tool call then goes ahead as though the hook had found nothing to block, which is the behavior your teammate sees. Convert the backslashes to forward slashes before the comparison, for instance with `FILE_PATH="${FILE_PATH//\\//}"` in a Bash script file.